**Two ways the Vaadin plugin examines code: a comparison**

The Vaadin plugin, which is listed in the Claude plugin marketplace for building Vaadin applications, has two features that look at work already written. They differ in subject and in how the listing presents them.

| | Workaround review | Theme check |
|---|---|---|
| How the listing presents it | One of the plugin's skills | An automatic check |
| What it looks at | Code containing workarounds where Vaadin already has an API | Theme usage |
| Timing given in the listing | None stated | After styling edits |

The first feature is a code review skill with a narrow target. A workaround, in this sense, is code written to get a result that Vaadin's own API already covers. The listing words the skill as "reviewing code for workarounds where Vaadin already has an API."

The second feature concerns styling. According to the listing, the plugin checks how the theme is being used, and it does so automatically whenever styling edits have been made.

Both features belong to a plugin that also supplies reference material. It can look up current Vaadin documentation, look up the Java API, and search for add-ons in Vaadin Directory. The lookups and the search retrieve information about what Vaadin offers, while the review skill and the theme check examine what an application's code and styling contain.